An exception at the point where Java code asks for the final message of a Claude stream can come from an unfinished read. If the program left the stream before its last event, the Anthropic Java SDK throws instead of handing back a message. A `com.anthropic.models.messages.Message` is available only once the whole stream has been read, and the call with this rule is `message()` on `MessageAccumulator`, the class that gathers the events.

```java
import com.anthropic.models.messages.Message;

Message message = accumulator.message(); // throws unless the stream was read to its end
```